`execution_identity` is the Update Agent body parameter that sets the execution principal for runs of an agent in the Claude Managed Agents beta. Sent to `POST /v1/agents/{agent_id}`, the value is a full replacement of the current one. Omitting the parameter preserves the existing identity. Sending null or `{"type": "service_account"}` restores the default.